A pull request that adds prompt caching to a Claude API integration can pass review without proving that a single request reads the cache. The proof comes from usage data, not from reading the code. Later, those cache reads might decline with nothing obvious to blame. To see what changed in that situation, the feature to use is Cache Diagnostics.